The LogMeIn Resolve connector for Claude can set up a remote support session and send the invitation without the technician leaving the conversation, according to its Claude marketplace listing. Among its tools is `close_remote_support_session`. The listing adds that session actions, like creates and updates in Resolve, are for the user to approve.